Version numbers 5.1 and 5.2 are used by four current Claude models: Claude Fable 5.1 (`claude-fable-5-1`), Claude Fable 5.2 (`claude-fable-5-2`), Claude Mythos 5.1 (`claude-mythos-5-1`) and Claude Mythos 5.2 (`claude-mythos-5-2`). The strings in parentheses are aliases, the IDs to use with the Claude API. Every one of the four has a 1M-token context window and a 128K-token max output. The Mythos pair is restricted to verified organizations. Opus, Sonnet and Haiku have no current model at either version.